An electronics hobbyist tool helps users debug circuit designs over long chats. After adding code that places a summary first and copies the last three messages behind it untouched, the developer starts seeing 400 errors on the follow-up request.

The copied reasoning is a likely cause. The tool uses threshold compaction, a Messages API beta (header `compact-2026-01-12`) that condenses older context into a `compaction` block. Claude produced the thinking blocks in the kept assistant turn while the full history was present. On models with preserved thinking, those blocks go through a prefix check, and they fail it once a summary stands where that history was. A failed check can cause a 400 error.

The remedy is to remove `thinking` and `redacted_thinking` blocks from the reinserted assistant turn, leave its text and tool blocks alone, and drop the turn if it ends up empty.